A `role: "system"` message is an entry in the `messages` array of the Claude Messages API that delivers a system instruction partway through a conversation. Its `content` accepts either a plain string or content blocks, exactly as `user` and `assistant` turns do. The instruction governs the conversation from the message's position onward. Models that support the feature include Claude Opus 5.6.

```json
{
  "role": "system",
  "content": "From now on, every suggestion must include explicit type annotations."
}
```